**Getting a timeline, patterns and deposition witnesses from a document set**

A litigator preparing for depositions may want a cited timeline of events, a view of how scope and deliverables shifted, and a short list of the best evidence and most important witnesses. One request can cover all of it. The lawyer gives Claude the discovery documents, such as contracts, change orders, email threads, status reports and invoices, and states plainly what they need to learn about the case. Citations that come back should be checked against the discovery index.